**What single webhook tells me a Managed Agents session's main thread is over for good?**

Use `session.status_terminated`. In Claude Managed Agents webhooks (beta), it fires when a session terminates, whether from an unrecoverable error or because the session was archived. The end of the primary thread, including archiving the whole session, surfaces through this event and no other.

The similarly named `session.thread_terminated` won't help here. It applies to child threads only, meaning the additional threads opened in a multiagent session, and it fires when such a thread was archived or exhausted its retries. To track both levels, subscribe your endpoint to both event types.